**Q: I'm writing a runbook. What's the correct sequence for deleting an EFS customer's user profile when it has a linked workspace?**

For an Enterprise Frontier Safeguards (EFS) customer on Claude Platform, use this order:

1. Stop all requests carrying the user profile ID, have the customer respond to open Safety Cases, and wait for them to close.
2. Download the files and message batch results that you need, and delete those that you must erase.
3. Archive each linked workspace, following the steps for an attached user profile.
4. If a bucket was attached, wait 3 hours.
5. Send the delete request.

Step 2 precedes step 3 because files and results can't be downloaded or deleted after archiving.